Selection bias in segmentation is described by the `/validate-data` skill, in the data plugin of Anthropic's knowledge-work-plugins repository, as defining segments by the very outcome being measured, which creates circular logic. The skill cites "Users who completed onboarding have higher retention", where those users self-selected, and "Power users generate more revenue", where they became power users by generating revenue. Its prevention is to define segments on pre-treatment characteristics, not on outcomes.